Finding something among all the notes in the NotePlan app on macOS is a job for which one Claude marketplace plugin lists two methods: full-text filters and property filters. The search is said to span all notes. This claim comes from the marketplace listing of Noteplan, the MCP server built for interacting with NotePlan.